**`list` then `update`: the Java token-rotation sequence**

`resources().list(...)` and `resources().update(...)` work as a pair when a Java program rotates the GitHub token on a Claude Managed Agents session. Listing yields the ID of the mounted repository, which the platform treats as a session resource. Updating takes that ID and stores the new token. Both calls are reached through `client.beta().sessions()`.

```java
var listed = client.beta().sessions().resources().list(session.id());
var repoResourceId = listed.data().get(0).asGitHubRepository().id();

client.beta().sessions().resources().update(repoResourceId, ResourceUpdateParams.builder()
    .sessionId(session.id())
    .authorizationToken("ghp_your_new_github_token")
    .build());
```

`get(0)` picks the first listed resource.